**Q: What can I read from Grafana's Alertmanager-style endpoints, and what goes in the `{am}` slot of the URL?**

These endpoints sit under `/api/alertmanager/{am}/api/v2/`. Per the grafana-api skill's reference in anthropics/claude-tag-plugins, `{am}` is either `grafana`, for the built-in Alertmanager, or the datasource UID of an external Alertmanager.

- `GET .../alerts` lists active alerts. It accepts `filter`, which takes a matcher such as `alertname="X"`, along with `silenced`, `inhibited` and `active`.
- `GET .../alerts/groups` returns alerts grouped per notification policy.
- `GET .../status` returns the Alertmanager config and version.

For the built-in Alertmanager, the grouped view is therefore `GET /api/alertmanager/grafana/api/v2/alerts/groups`.